# Worked example: all MCP Lead Maintainers leave

The governance document of the Model Context Protocol (MCP) project once named two Lead Maintainers (BDFLs), Justin Spahr-Summers and David Soria Parra, without saying what would happen if one or both left. SEP-2085, created on 2025-12-05, closed that gap to avoid uncertainty over leadership and decision-making authority. It is a Final proposal, so it shows the rules as accepted and omits later changes.

The scenario below is hypothetical, including its numbers. Suppose the project has a single Lead Maintainer and nine Core Maintainers, and all nine take part in every vote.

**The trigger.** The Lead Maintainer becomes unable to serve and cannot send written notice. Written notice is the usual start of succession. In its absence, the remaining Lead Maintainer(s) or the Core Maintainers can determine that the person is unable to continue. No other Lead Maintainer exists here, so the Core Maintainers make that determination and the process begins.

**The interim.** With no Lead Maintainer in place, the project operates by two-thirds vote of the Core Maintainers. A decision in this example needs six of the nine votes. The supermajority ensures that major decisions during the transition have broad support.

**The appointment.** The Core Maintainers must appoint a successor by majority vote within 30 days. Five of nine votes are enough for this step. The deadline keeps succession prompt while leaving adequate time to deliberate.

**The outcome.** Interim two-thirds operation lasts until the new Lead Maintainer is appointed. The Core Maintainers' fallback authority prevents a governance vacuum in the meantime.